**Q: I assumed the Qonto plugin for Claude only reads bank data. It can't help with billing customers, can it?**

It can. Qonto MCP, the integration listed in the Claude marketplace that brings a Qonto business account into Claude, goes beyond browsing. With it connected, Claude can manage the clients, products, and quotes in your Qonto account. On the billing side, it can issue and track client invoices and credit notes. For bills coming the other way, it can review pending supplier invoices. The listing describes the two sides with different verbs: "issue and track" for client invoices and credit notes, and "review" for pending supplier invoices. All of it runs with your existing access in the Qonto app.